**People on my team keep saying the model "hallucinated." What does that word cover, exactly? Only invented facts?**

The term is broader than that. A hallucination is generated text that is either factually incorrect or inconsistent with the context the model was given. A wrong historical date qualifies, and so does a summary that contradicts the report you pasted into the prompt.

Advanced language models aren't exempt: Claude can sometimes produce this kind of text too. For developers, the cost is reliability, because hallucinated output can undermine an AI-driven solution built on the model's answers. Prompting techniques such as permitting uncertainty, grounding answers in direct quotes and requiring citations reduce hallucinations significantly, though none of them removes the problem entirely.